Priya runs a four-person support team for a company that sells scheduling software to dental clinics. Her agents sort tickets, look up answers, write replies, pass bugs to developers and, when time allows, write help articles. She wants one assistant that can take part in all of those jobs.

Customer Support, a plugin listed in the Claude marketplace, turns Claude into a support co-pilot for a team like hers. Its listing names five kinds of work: it triages tickets, drafts responses, escalates issues, researches customer context, and builds the knowledge base by turning resolved issues into self-service content, meaning material that customers can read to help themselves. That list matches the jobs that Priya's agents already do. To get started, she uses the "Add to Claude" link on the plugin's marketplace page.